**Looking up one batch in the Claude API**

A developer who holds a batch ID and wants a description of that batch needs a read request to the Message Batches API. The answer comes back as an object of type `BetaMessageBatch`. To get it, send a GET request to `/v1/messages/batches/` followed by the ID. In the Claude API's beta reference, this operation is named Retrieve a Message Batch, and its full path template is `/v1/messages/batches/{message_batch_id}`.